**Can one Claude answer be finished across more than one API call?**

*I'm new to the Claude API. As I understand it, each request produces one reply, and if that reply hits its length limit halfway through, my only option is to ask again and get a new version. Is that right?*

Asking again isn't your only option. Resumable Messages, a beta feature, let a single assistant turn stretch over several requests. When a long response stops early, the API can pause the turn and give you a resumption token. A later request that carries this token gets the rest of the same response, because Claude continues from the point where it stopped and doesn't start over. The feature is meant for long responses, so a short one might come back without a token.